`skill-template.md` is a reference file of the data-context-extractor skill, which belongs to the data plugin in Anthropic's GitHub repository anthropics/knowledge-work-plugins. Its path is `data/skills/data-context-extractor/references/skill-template.md`, and its title is "Generated Skill Template." The file is the template to follow when generating a new data analysis skill for one particular company. It marks company-specific details with bracketed values such as `[COMPANY]` and `[WAREHOUSE_TYPE]`, and its opening instruction says to replace all `[PLACEHOLDER]` values.